**I'm new to shell pipelines. How does the `clean_gone` command pull the names of stale branches out of git's output, and do the odd symbols at the start of the lines trip it up?**

The `clean_gone` command in the commit-commands plugin (anthropics/claude-plugins-official) chains four commands together:

```bash
git branch -v | grep '\[gone\]' | sed 's/^[+* ]//' | awk '{print $1}'
```

`git branch -v` lists the branches, and `grep` keeps the lines marked [gone], the status for a branch deleted on the remote but still present locally. Next, `sed` strips one leading '+', '*' or space, and `awk` prints the first field, the branch name. Each name is then piped into a `while read branch` loop. Since the '+' that marks a worktree branch is removed, the pipeline handles both regular and worktree branches.